Parallel implementation in Thinh Le's Harness Loop plugin is organized by area of the codebase: several agents run at once, one per area, sharing a single set of contracts. Each takes one slice of a technical design that has already been settled. The role agent used this way, owner of the loop's third stage, is the `builder`.